A change in chat privileges reaches a Zoom Meeting SDK app through `onChatStatusChangedNotification(ChatStatus* status)`. An edited message triggers `onChatMessageEditNotification(IChatMsgInfo* chatMsg)`, and the start or stop of meeting chat sharing triggers `onShareMeetingChatStatusChanged(bool isStart)`. All three are part of `IMeetingChatCtrlEvent`. The Zoom plugin's Windows example implements the sharing callback by printing the new state:

```cpp
void MeetingChatEventListener::onShareMeetingChatStatusChanged(bool isStart) {
    std::cout << "Share meeting chat: " << (isStart ? "started" : "stopped") << std::endl;
}
```